Working in a small terminal pane beside his editor, Jun wants to look back at a long command that Claude Code stopped earlier and let it through. He cannot find the review tab under its old name, and once he locates the call, the approval is refused.

Both surprises come from Claude Code version 2.1.314. The review tab of `/permissions` is now called Recently blocked. The same release changed Recently blocked to refuse approving a call that the user can't read in full, including one the terminal is too short to show. Jun's pane cuts the command off, so the refusal follows. He needs the whole call readable, which in his case means a taller terminal. The tab's footer also says what Esc will do with marked rows.